**Can Claude hunt for reusable datasets on Synapse for me?**

*We're planning a reanalysis project, and I'd love to stop clicking through Synapse project by project. Can Claude look across the whole site?*

Yes. With the Synapse.org connector, Claude can search for reusable scientific data across the entire Synapse.org platform. Describe what you want in plain language, for example:

- "Find RNA-seq datasets related to Alzheimer's disease in Synapse"
- "Search Synapse for single-cell transcriptomics datasets"
- "Find genomic sequencing data for plexiform neurofibromas in the NF Data Portal"

Access to the data remains subject to each project's controls. Some datasets are publicly available, and others require approval from Synapse's governance team before you can access them.